**Does Claude automatically apply every size-shrinking trick when it makes a GIF with the slack-gif-creator skill?**

No. Anthropic's slack-gif-creator skill tells Claude to use its optimization strategies only when asked to make the file smaller, and then to implement a few of them. It lists five methods:

1. Fewer frames, through a lower FPS (10 instead of 20) or a shorter duration.
2. Fewer colors, with `num_colors=48` instead of 128.
3. Smaller dimensions, 128x128 instead of 480x480.
4. Duplicate removal, by passing `remove_duplicates=True` to the GIF builder's `save()` method.
5. Emoji mode, where `optimize_for_emoji=True` auto-optimizes the GIF.

If your Slack GIF comes out too large, ask Claude explicitly for a smaller file.